"Can a script that Claude runs touch anything beyond the repository?" a team manager at a fintech company asks her administrator. Their Macs start Code sessions in Claude Desktop on 3P through a corporate launcher, which runs Claude Code inside a `sandbox-exec` profile, and she assumes that Claude's commands get a tighter set of rights than Claude Code does.

They don't. A launcher's `sandbox-exec` profile gives the commands that Claude runs the same access as Claude Code. Three consequences follow from what the profile has to allow. Commands can read the certificate files, which is why a client certificate should be for that device or user alone. They can change the user's Claude Code settings in `~/.claude` and `~/.claude.json`. They can also change files that other programs keep in the user's temporary folder. The administrator should plan the profile with that reach in mind.